**I'm new to this and don't really know which QuickBooks report to ask for. If I just ask Claude how my business is doing, is there something in the "[Retiring] Intuit QuickBooks" plugin meant for a question that vague?**

There is. The `business-health-check` skill is intended for broad questions, and its description gives examples such as "how's my business doing?" and "give me the big picture". It synthesizes a QuickBooks business health briefing from multiple Intuit QuickBooks app reports, so the answer draws on several reports and not just one. The skill belongs to the "[Retiring] Intuit QuickBooks" plugin in the Claude marketplace, a connector that stops working in January 2027.